After a design workshop, product manager Lucía has a page of action items and wants a script to turn them into Linear tasks, then adjust a few later.

The Linear GraphQL mutation `issueCreate(input)` requires two fields, `teamId` and `title`, according to the linear-api skill's reference in Anthropic's claude-tag-plugins repository. It also accepts `description`, `priority`, `stateId`, `assigneeId`, `labelIds`, `projectId`, `cycleId`, `parentId`, `estimate`, `dueDate`, `subscriberIds` and `sortOrder`. Later edits go through `issueUpdate(id, input)`, which takes any subset of those fields, so changing only `dueDate` means sending only `dueDate`.

Since Lucía has many items, the bulk forms suit her better. `issueBatchCreate(input: {issues: [...]})` creates several issues in bulk, and `issueBatchUpdate(ids, input)` performs a bulk update on a list of issue IDs.